A developer expecting to upload a Model Context Protocol (MCP) server's binary to a central service, download server code from it, or have it run the server will not find those functions in the MCP project's official catalog. Hosting, distributing, and executing code or binaries lie outside its scope, because it catalogs metadata instead of acting as a package registry. This catalog is the official MCP Registry.